A new client comes to Olumide with investments accumulated over many years. Olumide wants to move those holdings into a different portfolio, and the client's first question is what the move would mean for his taxes. The J.P. Morgan Asset Management (55ip) connector in Claude for Financial Advisors is meant for this situation. It extends tax transition technology to Claude, so advisors can evaluate the tax impact of moving a client's holdings into a new portfolio. Claude for Financial Advisors is Anthropic's suite of connectors and workflow skills, and its connectors let Claude access the custodians, asset managers and wealth technology providers that advisors rely on most. With the 55ip connector, Olumide can evaluate the tax impact in Claude before he gives the client a recommendation.